**The primary thread in a multiagent Managed Agents session**

The primary thread of a multiagent Claude Managed Agents (beta) session receives the blocking events of the session's subagents, because the server cross-posts them there. Blocking tool calls are those that need an answer from your client, such as a custom tool call waiting for its result or a tool call waiting for confirmation under a permission policy.